**`emit_only=True` in MCP Events server SDKs**

`emit_only=True` declares an event type that has no check function, in the non-normative Python SDK guidance of SEP-3415, the Model Context Protocol (MCP) Events Extension (2026-10-05). It is meant for push-only upstreams that lack a cursor-addressable change feed and deliver by webhook, WebSocket, message bus or similar. The server passes those events on with `server.emit()`. Poll for such a type is served from the SDK's ring buffer, which emitted events fill.

```python
@server.event(
    name="incident.created",
    description="Fires when a new PagerDuty incident is created",
    emit_only=True,
    input_schema={ ... },
    payload_schema={ ... },
)
class IncidentCreated:
    pass
```